On his laptop, a developer has a small server listening at `http://localhost:5000` for a language-tutoring app. He wants Anthropic to call it when a Claude Managed Agents session goes idle. His staging server is not much different: it has a hostname known only inside the office network and listens on port 8443.

Neither address qualifies as a Managed Agents webhook endpoint, the URL to which Anthropic POSTs when a resource changes state. The URL has three requirements: it uses HTTPS, it is on port 443, and its hostname is publicly resolvable.

The laptop address fails all three. The staging server fails on the port and on the hostname, whatever protocol it speaks. He needs to deploy the handler where a public hostname serves HTTPS on port 443, then enter that URL in the Console under Manage -> Webhooks, the only place where endpoints are registered.